Your rollback options on self-hosted Claude Managed Agents can shrink without any operator action. Releases older than dynamic workflows (beta) can't start on a database after its first workflow run, and a failed run counts. That run can come unprompted, because the feature is on by default and an agent may launch a script-driven run on its own. The agents that can do so have the multiagent type `multiagent_20261001` and a definition that doesn't turn workflows off.